**`limit` on the messages usage report**

`limit` sets how many time buckets each page of the Admin API's `usage_report/messages` response contains. Paired with `bucket_width: "1h"`, a `limit` of 24 makes every page cover one day. A 3-day range therefore arrives as 3 pages of 24 buckets, 72 buckets altogether. This Anthropic endpoint requires an Admin API key (`sk-ant-admin...`). The Python parameters for that case are:

```python
from datetime import datetime, time, timedelta

end_time = datetime.combine(datetime.utcnow(), time.min)
start_time = end_time - timedelta(days=3)
params = {
    "starting_at": start_time.strftime("%Y-%m-%dT%H:%M:%SZ"),
    "ending_at": end_time.strftime("%Y-%m-%dT%H:%M:%SZ"),
    "bucket_width": "1h",
    "group_by[]": ["model"],
    "limit": 24,
}
```